Priya maintains a small Claude Code plugin for her data team and wants it to run checks automatically when certain things happen in a session. She has heard that Anthropic publishes guidance for plugin authors and wants to know where to look.

The place to start is the hook-development skill, version 0.1.0, in the plugin-dev toolkit. It lives in the anthropics/claude-plugins-official GitHub repository at `plugins/plugin-dev/skills/hook-development/SKILL.md`. The toolkit has seven skills, among them mcp-integration, plugin-structure and agent-development. This one covers hooks, which are scripts that execute in response to Claude Code events. It describes itself as comprehensive guidance for creating and implementing Claude Code plugin hooks, and its focus is the advanced prompt-based hooks API, in which a language model makes the decision instead of a bash script.